Reviewing a cluster before release, an operator at a fleet-telematics company lists what an agent's sandbox can connect to. She ticks off the internet, private networks, and the metadata server, then pauses over the services listening on the Kubernetes nodes themselves. The agents run on Claude Managed Agents (beta), and Anthropic's `cma-sandboxes` Helm chart gives each session a pod behind the chart's network policies.

Her doubt is justified. Those network policies don't cover the ports that the cluster's own nodes listen on. The gap exists on every cluster, whether Google Kubernetes Engine (GKE), Amazon EKS, or another kind. It applies in the default egress mode and also in `fqdnGke`, the hostname allowlist mode for GKE with Dataplane V2. Isolating the nodes is therefore the operator's job. The chart's install guide in the `anthropics/anthropic-cli` GitHub repository treats the topic under "Node isolation you own."